An app that needs to enter a Zoom meeting outside its own account must, from March 2, 2026, be authorized, and it has three token types to choose from: an On Behalf Token, meant for specific use cases; a ZAK Token, the Zoom Access Key; or an App Privilege Token, labelled OBF, the choice recommended for bots. This list of options appears in the 2026 authentication update of the Meeting SDK Linux reference, part of the partner-built Zoom plugin for Claude in anthropics/knowledge-work-plugins.